A tax analyst tried to pull cost-basis data for two tokens in one export, and the job ended in failure with the message "must select exactly one asset class".

That message comes from the TRES Finance Cost Basis Inventory report (`COST_BASIS_INVENTORY`). The tres-report-create skill of the TRES Finance plugin for Claude Code says the report requires exactly one asset-class id in `children_Asset_AssetClass_In: [String]`. A missing id or several ids make it finish with `status: ERROR`. The filter `children_BelongsTo_In: [String]` is optional and takes at most one value.

The trigger is also unusual. Although the report's `entitiesType` is BALANCE, which normally maps to `organizationBalance`, this one is triggered through `transaction`. For two asset classes, the analyst needs a separate export for each, with one id per run.